A researcher who wants to trace how a figure was produced needs the code behind it. Anthropic's Claude Science supplies that code with every figure it makes when converting raw data into reproducible figures. The same product also handles searches of scientific databases, and it can run GPU jobs and analyses lasting hours on computing clusters that belong to the researcher.